A grant writer at a conservation nonprofit asks Claude to run code that builds a budget spreadsheet and to write a summary document, both for a claude.ai project. The developer watching the screening server sees a request for the spreadsheet only.

That matches how file checks work. The feature, in beta for Claude Enterprise organizations and unavailable to some, sends upload details to the organization's AI security server. Files such as spreadsheets that Claude saves to a project from its code-running environment are covered. Project documents that Claude writes in that environment are not.

Project documents from other origins do get checked: those a member saves, and those that Claude Code or Cowork writes on a member's computer while signed in with that member's account. Had the grant writer saved the summary as a project document herself, it would have been covered.